The operations lead at a small logistics firm wants an assistant that works through a backlog of shipment files over several hours, keeping track of its progress. His one engineer has no time to write the code that calls a model, runs each tool it asks for, and keeps a machine alive for it.

Claude Managed Agents (CMA) takes on that part. It is a hosted agent harness, meant for long-running, asynchronous, stateful work. The engineer defines the agent, meaning its model, its prompt and its tools. Anthropic then runs three things on its own servers: the agent loop, the execution of tools, and a sandboxed Linux container for the work. The alternative is the Messages API, where the developer builds their own loop. Since this firm's job is long and must remember state, and nobody wants to write the loop, CMA matches the need.